The Analytics page in the tenant admin portal of Claude for Government shows tenant admins usage and estimated spend across their organizations. Access is limited to tenant admins at eligible customers, and the page is in beta. Anthropic's Claude changelog announced it on Dec 17, 2026, together with other usage and spend views for Claude for Government.